**Zoom Meeting SDK for Web: browser version policy**

The Zoom Meeting SDK for Web supports the current release of a browser together with the two releases before it. This policy is stated in the browser support reference of the Meeting SDK skill in the Zoom plugin, a partner-built Claude plugin for planning, building and debugging Zoom integrations, kept in the anthropics/knowledge-work-plugins repository. The reference illustrates the rule with hypothetical current versions. If Chrome 140 is current, Chrome 138, 139 and 140 are supported. If Safari 18 is current, Safari 16, 17 and 18 are supported.